The Deprecated state of a Model Context Protocol (MCP) feature begins when the specification revision carrying the deprecation edits is released as Current. The minimum deprecation window, the months the feature must remain Deprecated, is counted from that release. It is not counted from the date on which the deprecation SEP (Specification Enhancement Proposal) reaches Final.